**What is Claude for Manufacturing, and is anyone supporting it?**

Claude for Manufacturing is a plugin kept in Anthropic's GitHub repository anthropics/claude-plugins-official. It bundles skills for everyday plant work, including quoting make-to-order jobs, writing nonconformances and 8Ds, diagnosing breakdowns and reporting the morning numbers.

Support is limited. The plugin's README labels it a reference implementation that is "Not actively maintained or monitored, and not accepting contributions." It adds that issues and pull requests may not receive a response, and that the project is provided AS IS, without warranty.